**Effort levels depend on model and `thinking` together**

Effort levels on the Claude API are not all valid in every request. Which ones a model accepts is determined partly by the `thinking` setting that the code sends, and certain settings cause the top levels to be rejected with a 400 error. A model's list of effort levels is therefore insufficient for planning an effort sweep (a comparison of levels on one sample). The levels need checking against both the model and the `thinking` configuration actually in use, and only the accepted ones go into the sweep.